**Tracking open runs and printing phase names**

*My phase events only show IDs like `wrph_01Kd3a1f3`. How do I get readable names, and how do I know which workflow runs are still open?*

Keep two maps while you read the Claude Managed Agents (beta) event stream. A workflow run is one execution of an agent-written program, and `workflow_run.created` lists its phases. Save the run and its phase names there, and pop the run on `workflow_run.status_ended`, where `event.result.type` gives the outcome. Fall back to the raw phase ID, because the API doesn't guarantee that it appears in `phases`. In Python, with `stream` as the session's open event stream:

```python
open_runs = {}
phase_names = {}

for event in stream:
    match event.type:
        case "workflow_run.created":
            open_runs[event.workflow_run_id] = event.name
            for phase in event.phases:
                phase_names[event.workflow_run_id, phase.id] = phase.name
        case "workflow_run.phase_started":
            phase_id = event.workflow_run_phase_id
            print(phase_names.get((event.workflow_run_id, phase_id), phase_id))
        case "workflow_run.status_ended":
            name = open_runs.pop(event.workflow_run_id, event.workflow_run_id)
            print(name, event.result.type)
```